**What the Anrok plugin lets Claude read**

The Anrok plugin, once connected to Claude, gives read access to six kinds of Anrok tax data: transactions, filings, nexus status, customers, exemption certificates and product mappings. Its Claude marketplace listing names all six as things to read after connecting Anrok. The listed tools follow the same categories, with names such as `get_transaction`, `list_filings`, `get_nexus_status`, `list_customers`, `list_certificates` and `list_product_id_mappings`.